The beta header `thinking-binding-controls-2026-08-01`, passed in `anthropic-beta`, decides whether you can see thinking-block drops at all in the Claude Messages API. Leave it off and the response has no `input_transformations` field, so a replayed `thinking` block can be dropped with no trace in the body. Send it and a thinking-capable model always returns the field. A clean result looks like this:

```json
{"input_transformations": []}
```

The empty array confirms two things: no block was dropped, and no block failed the check.